Support leads at a concert ticketing company have an admin page for live agent sessions, and they file two complaints. An edit made while the agent is working seems to be ignored, and removing a session leaves the page waiting for news.

Both match how Claude Managed Agents (beta, header `managed-agents-2026-04-01`) behaves. A `session.updated` event fires when a session update request changed at least one field, and it includes only the fields that changed. Updates apply on the next turn, so the page can say "takes effect next turn." It should merge the changed fields into what it displays instead of replacing the whole record.

For removal, the signal is `session.deleted`. It ends any active event stream, and the session emits no further events. The page should mark the session as gone and stop listening.